`ANTHROPIC_MODEL` selects the primary model for Claude Code on Amazon Bedrock, and it accepts two kinds of value: an inference profile ID or an application inference profile ARN. Use one form or the other, shown here in Bash or Zsh:

```bash
# Using inference profile ID
export ANTHROPIC_MODEL='us.anthropic.claude-sonnet-4-6'

# Using application inference profile ARN
export ANTHROPIC_MODEL='arn:aws:bedrock:us-east-2:your-account-id:application-inference-profile/your-model-id'
```

Replace `your-account-id` and `your-model-id` in the ARN with your own values.